After a bad configuration change, a backend engineer's Claude Code session host exited several times in quick succession and then stayed down. He has corrected the mistake, but the service is no longer coming back on its own, even though it is set to always restart.

His runner, part of a Claude Code self-hosted environment (public beta, Team and Enterprise plans), runs as a systemd unit with `Restart=always`. A systemd unit has a start rate limit, five starts in 10 seconds by default. When the unit reaches that limit, systemd stops restarting it.

He has two ways to bring the runner back. He can start the unit again once the rate limit's interval has passed, or he can run this command and then start it:

```bash
systemctl reset-failed
```

An alert on the unit's restart count would tell him about repeated exits.